**I assumed the AI Fluency Index sorted each Claude.ai conversation into a single behavior category. Is that right?**

That isn't how it worked. For the AI Fluency Index, published in February 2026, Anthropic ran 11 separate binary classifiers, one for each behavioral indicator. A behavioral indicator is an observable action taken to show AI fluency, such as iteration and refinement or questioning the AI's reasoning. Each classifier made its own present-or-absent call, so one conversation could register several indicators at once. The report lists this binary approach among its limitations: marking a behavior as simply present or absent likely misses nuance, including arguable or partial demonstrations and overlapping signals between behaviors.